An insurance claims tool has an operations screen that shows 25 broker customers at a time. Its developer wants each row to display the buckets that the broker has registered, and his first draft puts all 25 customer IDs into one lookup.

On Claude Platform, customer-held buckets used with Enterprise Frontier Safeguards (EFS) are listed through the Admin API endpoint `GET /v1/organizations/external_storage`, which calls them External Storage. The endpoint filters by customer with the `user_profile_ids[]` parameter. Each value is a user profile ID, such as `uprof_011CZkZCu8hGbp5mYRQgUmz9`.

That filter accepts up to 10 IDs. Twenty-five IDs exceed the limit, so the developer splits them into groups of 10, 10 and 5, makes three filtered requests, and combines the results for the screen. A detail page for a single broker needs only one ID in the filter.